A weekly security report at a streaming music startup paints a row green whenever someone signs off on a setting. One green row turns out to describe a setting that was never put in place. The developer's code had looked only at whether a statement was recorded and ignored what the statement said.

For Security posture activities in the Compliance API Activity Feed, the content of the statement is in `status`, which holds the attestation's value. An attestation is a person's recorded statement about a security control, one recommended setting or practice. Consider these fields:

```json
{
  "control": "directory_sync_enabled",
  "action": "attested",
  "status": "accepted_risk"
}
```

The value `accepted_risk`, shown as Accepted risk, means that the control is not in place and that the organization accepts the risk. The report should read `status` and label such a row accordingly.